An in-progress message batch, meaning a group of Claude Messages requests that the Message Batches API is still working through, has to be canceled before it can be deleted. Direct deletion is not possible at that stage. The order is fixed: cancel the batch, then send the delete call with the batch's ID.

```
DELETE /v1/messages/batches/{batch_id}
```

Cancellation might not take immediate effect, so polling the batch's status between the two steps shows when processing has ended.